**I'm new to this. How do I set up my notebook and API key to follow the compaction recipe?**

The Claude Cookbook's November 24, 2025 recipe on automatic context compaction uses the Anthropic Python SDK (version 0.74.1 or later, on Python 3.11 or higher). Start by installing the two dependencies:

```python
%pip install -qU anthropic python-dotenv
```

Next, put your key in a `.env` file:

```
ANTHROPIC_API_KEY=your_key_here
```

Then load the environment variables, set the model and create the client:

```python
from dotenv import load_dotenv
load_dotenv()

MODEL = "claude-sonnet-4-6"

import anthropic
client = anthropic.Anthropic()
```

Calling `load_dotenv()` loads the variables from your `.env` file, and the recipe creates the client with no arguments afterwards. The model used in the recipe's example is `claude-sonnet-4-6`.